Waiting in JavaScript for a user to approve a browserless Zoom device takes a loop that tells retryable errors from final ones. After each sleep of `interval * 1000` ms and an axios POST to Zoom's token endpoint, a failed call is handled inside the loop's catch block:

```javascript
const err = error.response?.data?.error;
if (err === 'authorization_pending') continue;
if (err === 'slow_down') { interval += 5; continue; }
throw error; // expired_token or access_denied
```

A successful call returns `response.data`, which holds the tokens. This logic comes from `pollForToken(deviceCode, interval)`, the device-flow example in the Zoom plugin's zoom-oauth skill (anthropics/knowledge-work-plugins).